Authenticating a user, keeping site preferences and providing security are basic functions on Anthropic's websites, including claude.ai. Even the preference to opt out of cookies is a site preference handled at this basic level. Anthropic groups the cookies that perform these jobs under the label necessary cookies, the one category of its three (the others are analytics and marketing) described as impossible to refuse.